The `matter-workspace` skill in Anthropic's litigation-legal plugin sets a check at the start of its instructions and a confirmation at the end. Claude is told first to read the practice profile at `~/.claude/plugins/config/claude-for-legal/litigation-legal/CLAUDE.md` and confirm that `## Matter workspaces` is populated. The last numbered instruction reads: "Show the user what changed and confirm before writing."